An answer from Claude to a question about the open file, such as an Excel workbook, is the sign an administrator looks for after assigning the Office add-in in the Microsoft 365 admin center. The question has to come from a session signed in as one of the assigned users. Getting that reply confirms the deployment of Claude for Microsoft 365, which Claude for Government provides in early access.